**Weird: I answered the tool call from Claude's script and immediately got `stop_reason: "tool_use"` again. Did my result get lost?**

Probably not, since repeated pauses are normal. Programmatic tool calling on the Claude API, which requires code execution tool version `code_execution_20260120` or later, lets code written by Claude call your tools from inside a container. After your `tool_result` arrives, the code continues from the point where it stopped and processes the data. If it then calls another tool, the next response pauses again with further programmatic `tool_use` blocks. Otherwise the code execution finishes and Claude carries on with the turn. A single turn can go through several such rounds. Build your client as a loop: whenever a `tool_use` block's `caller` names a code execution version, send results for the pending calls and inspect the next response.